Hoping to sign in before a records review, Jamal, an archivist, watches Firefox load an error where Claude for Government should be: "Secure Connection Failed", with the code `PR_CONNECT_RESET_ERROR`. A coworker describes a similar page in Chrome reading `ERR_CONNECTION_RESET`.

Either error, shown in place of Claude for Government or its sign-in page, means that a web filter, firewall, or proxy reset the connection. The reset may have happened on the agency's network or on the Claude for Government side, and the error alone doesn't say which.

Jamal's first test is to open the same address in a different browser on the same computer. If it opens there, he or his technician should check the proxy and DNS settings of the first browser. If it fails there too, the next step is trying the address from outside the agency's network.